The `fast-mode-2026-02-01` beta flag is not part of a fast mode request for Claude Opus 5.5 on Claude Models on Google Cloud (Anthropic managed). A plain Messages request to that model only needs the `speed` field:

```json
{ "speed": "fast" }
```

Managed Agents on this Anthropic-operated platform is more restrictive about models than the Messages API is. There, fast mode exists for Claude Opus 5.5 and for no other model.